The cursor used for paging through Claude Code Analytics API results encodes the position of the last record. It is delivered in a response's `next_page` field and sent back through the `page` parameter. Pagination stays stable even as new data arrives, because each pagination session, the run of requests from first page to last, maintains a consistent data boundary. As a result, that run neither misses records nor returns duplicates.